Feeding in twice as many transcripts of similar length roughly doubles the bill when Claude curates an agent's memory, and longer transcripts raise it in about the same proportion. For that reason, a first run should use only a few sessions, with larger batches following after the curated memory looks good. This near-linear relationship between input sessions and cost describes dreams, the research preview Claude Managed Agents jobs that rebuild a memory store from past sessions.